Both `session.usage` and the session object's `usage` field report the cumulative usage totals of a Claude Managed Agents session, and the numbers in them are the same. The first is an event that shows up in the events list and on the session stream. The second is read from the session object. Child threads have streams of their own, and `session.usage` does not appear on those.